Shop by Razorpay, Razorpay's listing on the Claude marketplace for shopping with Indian merchants, provides 14 tools. In alphabetical order they are `add_to_cart`, `apply_offer`, `clear_cart`, `complete_checkout`, `create_checkout`, `get_address`, `get_offers`, `get_order_status`, `get_product_details`, `remove_from_cart`, `remove_offer`, `search_products`, `update_cart_item` and `view_cart`. A tool here is a named action that becomes available once the listing is added to Claude.